**Diagnosing a Terraform run that authenticates as the wrong identity**

You are at a terminal, managing Managed Agents resources such as `anthropic_beta_agent` on the Claude API with the Anthropic Terraform provider (beta), and the provider seems to be using a credential you didn't intend. Work through three checks.

**Check 1: exported variables.** Look in your shell for `ANTHROPIC_API_KEY` and `ANTHROPIC_AUTH_TOKEN`. Either one, once exported, wins over every profile and gives no warning. The exception is a provider block that sets `profile`. Unset the variable, or name the profile in the block.

**Check 2: the active profile.** A profile is a named login kept by the `ant` CLI, and `ant profile list` puts `*` beside the active one. An earlier `org:admin` login into `--profile admin` leaves `admin` active, and Managed Agents resources need a workspace login. Go back with `ant profile activate <profile>`, naming the profile that was active before that login. If no profile was active then, or it was already `admin`, choose another workspace login. If you have no workspace login at all, run:

```bash
ant auth login --profile default
```

**Check 3: the kind of credential.** Managed Agents resources accept only a credential that acts in one workspace. That means a plain `ant auth login`, a federation profile scoped `workspace:developer`, a workspace-scoped API key, or an unscoped API key together with `workspace_id` (provider 0.2.0 or later, and not an Admin API key).

For terminal work, the normal choice among these is signing in with `ant auth login`. Turn to an API key only when neither that sign-in nor a Workload Identity Federation profile works.